**I opened the Claude Console to look up my MCP tunnel and I'm not seeing it. Where should I be looking for its domain?**

Go to the MCP tunnels page at `platform.claude.com/workspaces/default/resources/mcp-tunnels`, then check the workspace picker in the sidebar. It has to be set to the workspace that holds the tunnel. Open the tunnel from that page, and its detail page shows the tunnel domain. If Anthropic's Helm chart created the tunnel, the workspace to select is your organization's default one, unless you set `api.wif.workspaceId` in `values.yaml`. MCP tunnels on Claude Platform are in research preview. The domain from the detail page is what you use to verify the deployment, and manual installs also set it as `gateway.config.tunnel_domain`.